`analysis_use_code_execution` is an option of the merchant agent in anthropics/commerce-agents that mounts the hosted sandbox for analysis. It works on the Anthropic API only, which includes a Foundry deployment hosted on Anthropic. The SQL query method has no such restriction and works everywhere (`docs/deployment.md`). On the Agent SDK, the same analysis contract takes the form of a subagent whose tools are exactly the read tools, built by `build_analysis_agent` in `merchant_agent_sdk/agent.py`.